A dedicated specialist, in Claude Managed Agents (beta), is a separate agent built for one kind of sub-task in a multiagent session. It has its own model, a narrow `system` prompt and only the tools it needs. In the Python SDK, each specialist gets its own create call, and the lead (the coordinating agent) then rosters the returned ID in its `multiagent` config.

```python
verifier = client.beta.agents.create(
    name="Extraction verifier",
    description="Checks one JSON file against its source document and reports corrections.",
    model="claude-sonnet-5-6",
    system="Compare the JSON file you are given with its source. Report each mismatch.",
    tools=[{"type": "agent_toolset_20260401",
            "default_config": {"enabled": False, "permission_policy": {"type": "auto"}},
            "configs": [{"name": n, "enabled": True} for n in ("read", "glob", "grep")]}],
)
# verifier.id goes in the lead's multiagent subagents predefined_agents list
```